A front-end developer at a retail chain is building an internal dashboard of the integrations that employees have asked to use with Claude. He wants a colored badge for each row and needs to know how many states to design for.

The answer is three. In the beta Connector Requests API on the Claude platform, a Connector Request is an organization's record of members asking for a directory connector, and its status has the type `BetaConnectorRequestStatus`:

```
BetaConnectorRequestStatus = "approved" or "denied" or "pending"
```

His badge component therefore maps `"approved"`, `"denied"` and `"pending"` to one color each. The values are lowercase strings, so his comparisons should use exactly those spellings. Two of them line up with the API's two POST actions on a request, whose paths end in `/approve` and `/deny`.